**Q: No connector for our maintenance software. I assume the plugin can run off an exported file instead?**

That's right. In Anthropic's Claude for Manufacturing plugin, when a plant's CMMS (the maintenance system that holds work orders for machines) has no live connector, the onboarding skill supplies a ready-made maintenance export specification for you to hand to IT. It defines a CSV of work orders that lands in the plant's export folder. Three skills read that export in place of a CMMS connector: `breakdown-diagnosis`, `daily-production-report` and `data-consolidate`.